**Routing between Opus and Haiku**

Consider a service that sends some requests to Claude Opus 5 and others to Claude Haiku 4.5. Left to their defaults, the first model preserves all earlier thinking and the second preserves only the current turn's. Code like this should not depend on per-model defaults. The recommended practice is to state the thinking policy in the request: include the beta context editing strategy `clear_thinking_20251015`, which overrides the default, and give `keep` an explicit value.